When a clinician writes "rule out", "suspected" or "probable" before a diagnosis, an outpatient claim carries the ICD-10-CM code for the presenting symptom, and the uncertain diagnosis is not coded at all. A condition that shows up in the note purely as history, with no treatment that day, is left off as well. Both exclusions are instructions of the icd10-cm-skill in Anthropic's Claude for Healthcare plugin.